**A draft instead of a change**

A drafted change and a statement that nothing was changed are what a user gets after asking a Claude for Manufacturing skill to alter data in the plant's ERP, for example by releasing a manufacturing order (MO). The skill makes no write call, and a person enters the change in the system. The plugin's shared ERP connector file prescribes this response for write requests aimed at Infor M3.